**If I batch-check file IDs on the Claude Files API and one is bogus, the whole call fails and I catch the error, right?**

No error comes back in that case. The list endpoint accepts up to 100 file IDs in one request as `ids[]` query parameters, which lets you check a known set of files without paging. When an ID doesn't resolve to a file in your workspace, the API simply leaves it out of the response's `data`.

An exception handler therefore won't see it. Collect the IDs of the files in `data` and compare them with the IDs you requested, for example in Python:

```python
missing = set(requested_ids) - set(returned_ids)
```

Whatever ends up in `missing` did not resolve in your workspace.